**Doesn't clicking Resume tell risk detection to leave an agent alone from then on? Ours got paused a second time on self-hosted Managed Agents.**

Resuming doesn't exempt the agent from later checks. Risk detection has a **Pause agents automatically** rule, and an agent that still meets that rule after you resume it can be paused again by the next check. A second pause means that your agent still meets the rule, so compare the agent against it before resuming once more.

You'll need the right role for that step: only an administrator can resume an agent that risk detection or an administrator paused.